The Admin API's group endpoints, `/v1/organizations/rbac_groups` and the `/members` paths beneath each group, let a Claude Enterprise (claude.ai) organization manage its groups and their membership programmatically. Claude Console (Claude Platform) organizations do not have these endpoints. Every request needs an Enterprise Admin API key whose scope fits the HTTP method: `read:rbac_groups` covers `GET`, and `write:rbac_groups` covers `POST` and `DELETE`. A key with the read-only `read:org_audit` scope can also make the `GET` calls.